**Three kinds of government message that share one Anthropic address**

A government may want to submit content for removal. An official request may ask Anthropic for documentation or information. An authority or regulator may simply be looking for a way to get in touch with the company. These three cases all lead to the same place, the email address that Anthropic designates as its point of contact for authorities and regulators. That mailbox is set aside for those uses, so other inquiries go elsewhere.